**Comparison: General and Specific Order Tools in Commerce Layer Metrics**

The Commerce Layer Metrics plugin, found in the Claude marketplace, makes the Commerce Layer Metrics MCP server available to add to Claude. Its listing names it the Metrics Local MCP Server and says that it exposes tools for working with the Commerce Layer Metrics API. The listing also claims that almost any kind of data can be extracted from an organization's history of orders, returns or carts. Among the listed tools, those for orders fall into two groups that are named differently.

| | General order tools | Specific order query tools |
|---|---|---|
| Count | Four | Six |
| Naming | The resource followed by a tool type | A phrase that states the query |
| Parallel set for carts and returns | The same four types | None listed under matching names |

The general group applies the types breakdown, date-breakdown, search and stats to orders, which yields `orders-breakdown`, `orders-date-breakdown`, `orders-search` and `orders-stats`.

The specific group names a particular question in each tool. Three of the six share the prefix "orders-by": `orders-by-bundle`, `orders-by-currency` and `orders-by-day`. Two start with "latest", namely `latest-archived-orders` and `latest-placed-orders-from-customers-with-specific-email-domains`. The sixth is `orders-associated-with-a-specific-promotion`.

Dates appear in both groups, since `orders-date-breakdown` is a general tool and `orders-by-day` is a specific one. The marketplace listing does not describe how individual tools differ, and it links to the Metrics API documentation at https://docs.commercelayer.io/metrics.